**Continue with Claude** is the option offered in a dialog box in Claude when someone adds a connector that has the dialog box turned on. It is part of Sign in with Claude (beta). The person can be adding the connector from its listing or from a suggestion in a chat. The connector's authorization server, which handles the connector's login, then signs the person in with Claude and creates their account. The person returns to Claude with the connector connected.